**Why a mod's saved value comes back `undefined` in the cloud**

A Claude Code mod may save a counter on a laptop and then find nothing under the same key when it runs in an Anthropic-hosted cloud environment. The cause is where the data lives: in such an environment, Claude Code keeps the mod's key-value store, `$.store`, on the VM of that session, and keys written only on another machine or another VM are absent there. The fix in the mod's JavaScript is a fallback on every `$.store.get` call, such as `0` for a count:

```javascript
const saved = Number((await $.store.get('count')) ?? 0)
```